Step 2 of the `custom-connector` skill in Claude for Manufacturing scopes the need before looking at access. The skill calls "Connect our ERP" unbounded and unbuildable, and contrasts it with a single data flow that it describes as buildable today: "Pull closed work orders with actual cost, so `quote-build` has real cost history". Here `quote-build` is the plugin skill being served. According to the skill, scope keeps the work to an afternoon instead of an engagement.